A platform engineer at an insurance firm wants to script Claude's setup in Slack, and she needs a key for her scripts to authenticate with. She isn't sure whether she can make one herself or must ask someone.

For the Claude Tag API (in beta, for organizations on a Claude Enterprise plan), only the organization's primary owner can create the key. The primary owner does so in **Organization settings > API** at claude.ai/admin-settings/api-access. To manage bundles, which hold the credentials and network access that Claude uses, the key gets the `read:claude_tag` and `write:claude_tag` scopes. She can then store it in the `ANTHROPIC_API_KEY` environment variable for her requests.

A key with `write:claude_tag` can change credentials and network access that people added in claude.ai, so the firm should limit who holds it.